**Empty `content` in a thread's `assistant` message**

An `assistant` message with empty `content` records a turn on a Claude API message thread that ended with no complete block. Under Resumable Messages (beta header `resumption-2026-10-08`), this message stays in the developer's own copy of the conversation when two conditions hold: the turn produced no complete block, and the developer doesn't resume the turn. The message is kept as it is, with nothing in `content`.